**Q: I manage a group where everyone uses AI on their own. Does Anthropic teach anything about using it together as a team?**

It does. Claude Academy (academy.claude.com) has a course called "Building effective human-agent teams", which is in beta. The course explores the benefits of moving from single-player to multiplayer AI, and it teaches you how to prepare your team for that shift.

The course is part of the AI Fluency material, which covers mindsets and mental models that hold up as models and features change. Claude Academy also offers free learning material on Claude Tag, the Anthropic product for work that belongs to a team, where people tag Claude in Slack and delegate in the open.